What carries over unchanged, and what doesn't, when a Claude API integration is pointed at a Google Cloud project? The `anthropic-beta` and `anthropic-version` headers carry over. So do the shape of each request body, the streaming behavior and the responses that come back. The address that requests are sent to is the part that changes. This split describes Claude Models on Google Cloud (Anthropic managed), where Anthropic operates the API; Vertex AI is a different case, with its own endpoints and its own request format.